**Q: What can I actually do with Code Artifacts through Anthropic's Compliance API?**

The Code section of the Compliance API has four endpoints, all under the path `/v1/compliance/apps/code/artifacts`. List Code Artifacts enumerates Artifacts, Download Code Artifact Version Content fetches one version, Download Code Artifact Content fetches the current content, and Delete Code Artifact permanently removes an Artifact with all its versions. Three of them use `GET` and the last uses `DELETE`:

```
GET    /v1/compliance/apps/code/artifacts
GET    /v1/compliance/apps/code/artifacts/{artifact_id}/versions/{version_id}
GET    /v1/compliance/apps/code/artifacts/{artifact_id}/content
DELETE /v1/compliance/apps/code/artifacts/{artifact_id}
```

Apart from the list call, each endpoint takes an `artifact_id` in its path, and the version download also takes a `version_id`.